A seller who replies "yes, go ahead" to a proposed promotion will find that nothing in the store has changed, because words in the chat carry no approval. The promotion waits as a staged change until a human acts through a channel separate from the conversation: an always-ask permission policy on the apply tool under Claude Managed Agents, a console confirmation prompt under the Claude Agent SDK, or a merchant portal button under the Messages API. This is the approval design of the merchant agent in Claude for commerce, an open-source blueprint for commerce agents built on Claude.